After an acquisition, a parking-payments company inherited an AWS account that the seller's Anthropic organization had once used. Its **Test setup** in the Claude Console fails with "Another organization's External Storage", and the team fears it must open a fresh account.

For Enterprise Frontier Safeguards (beta) customer-owned storage on Amazon S3, that isn't required, and the account can stay. The order of work is:

1. Verify that the deployed file is the one the **Connect storage** dialog gives for this bucket, then test again.
2. If the failure persists, pick a new bucket name with its own key and roles. Begin from **Connect storage**, because **Finish setup** retains the old account and bucket name.
3. If the new bucket hits the same failure, tell your Anthropic account team.

When no other organization has used the account, go straight to step 2.